**`ANTHROPIC_CUSTOM_HEADERS`**

`ANTHROPIC_CUSTOM_HEADERS` lets developers add headers of their own to the API requests Claude Code sends, so an LLM gateway receives them alongside Claude Code's standard headers such as `anthropic-version` and `anthropic-beta`. There is one exception. Under company sign-in, Claude Code drops a custom `Authorization` header or a custom `x-api-key` header rather than sending it, and `Authorization` carries the company sign-in's token.